# Reviewer notes: a hand-built tab summary in a Python browser executor

This Python helper was submitted for an executor that serves Claude's browser use tool (`browser_toolset_20260801`). It builds the `content` of a `screenshot` result. `image_block` is the captured image, and `tabs` is the list of all open tabs.

```python
def screenshot_content(image_block, tabs, tabs_changed):
    state = {"type": "browser_state", "tabs": tabs}
    if not tabs_changed:
        return [image_block]
    return [image_block, state]

def tab_summary(tabs):
    return "Tab Context:\n" + "\n".join(t["url"] for t in tabs)
```

**Delete `tab_summary`.** Other members append it to their text, but the API already produces this footer from the `browser_state` block when a result includes text, placing it after a blank line. The application should send the block alone. The API's version looks like this:

```text
Tab Context:
- Executed on tab_id: tab-1
- Available tabs:
  • tab_id tab-1: "Documentation" (https://example.com/docs)
  • tab_id tab-2: "Pricing" (https://example.com/pricing)
```

The `Executed on` line shows the `tab_id` that the call passed, falling back to the active tab when it passed none. No line in this list is marked `(current)`.

**Add text to the screenshot result.** Returning `[image_block, state]` delivers no tab news, because a result lacking a `text` block has its tab context neither rendered nor remembered. Claude would receive it only on the next result that pairs text with a block. One exception exists: if the block reports a download event, the API creates a text block for the download lines and puts the footer after them.

Suggested replacement:

```python
def screenshot_content(image_block, tabs):
    return [
        image_block,
        {"type": "text", "text": "Screenshot captured."},
        {"type": "browser_state", "tabs": tabs},
    ]
```

The `tabs_changed` flag is gone because repeated, identical tab state isn't rendered a second time.